Google Cloud KMS is where the key goes when an organization on Claude Models on Google Cloud (Anthropic managed) has Anthropic encrypt certain stored data with a key of its own. Before starting the setup of this feature, customer-managed encryption keys (CMEK), the person responsible should confirm that they hold the required role. That role is Claude Admin, identified as `roles/claude.admin`.